Patchstack is a plugin listed in the Claude marketplace, at claude.com/marketplace/plugins/patchstack. It connects a JS/Node project to Patchstack and does three things along the way. It checks the project's packages for known vulnerabilities, it adds runtime protection, and it supplies one link for connecting a Patchstack account. The marketplace listing offers an "Add to Claude" button for the plugin.